**What silent breakage should I grep for in PHP SDK v1?**

*Reviewing our upgrade of the Claude PHP SDK to v1 (API version `2026-10-21`). Is there an enum-related bug that wouldn't raise an error?*

Yes: look for places that set a property with an enum case, read it back, and compare it with that case. Version 1 stores the case's value, so such a comparison is now false and nothing throws to warn you. Compare against `->value`:

```php
$tool = CodeExecutionTool20250825::with(allowedCallers: [AllowedCaller::DIRECT]);

// Now false
in_array(AllowedCaller::DIRECT, $tool->allowedCallers, true);

// Correct in v1
in_array(AllowedCaller::DIRECT->value, $tool->allowedCallers, true);
```

The `with()` call itself needs no edit, because it still accepts a case. Objects that the SDK builds from a response behave as they did before.